# Code review: a launcher for Claude Managed Agents sessions

The change under review uses the Python SDK to create a Managed Agents session and seed it through `initial_events`, the array of events sent along with the create request.

```python
session = client.beta.sessions.create(
    agent=AGENT_ID,
    environment_id=ENVIRONMENT_ID,
    initial_events=[
        {"type": "user.message", "content": [{"type": "text", "text": "Review the auth module."}]},
        {"type": "user.message", "content": [{"type": "text", "text": "List the findings by file."}]},
    ],
)
# Next: wait for idle -> running, then log the event IDs from the response.
```

**Comment 1: the planned wait never ends.** With a non-empty `initial_events`, the agent loop starts during this call and the session comes into existence as `running`. No `idle` phase precedes it, so the transition being waited for does not happen. Read `status` from the create response to confirm that work began.

**Comment 2: the response has no event IDs to log.** The create response does not echo the seeded events. Their IDs are assigned by the server and have to be fetched by listing the session's events.

**Comment 3: ordering needs no extra code.** Both messages are validated and persisted in list order, each with its ID, before `create` returns. The platform treats them as though they had been posted to the send-events endpoint just after the session was made, under the same content rules. They are therefore already stored when the listing call runs.

Suggested replacement for the trailing comment:

```python
print(session.status)
events = client.beta.sessions.events.list(session.id)
```